# How to start using connectors in the Claude apps

Connectors let Claude access another app on your behalf. These steps reflect what Anthropic described in its announcement of April 23, 2026.

1. **Check availability.** As of that date, every plan included connectors. Mobile was in beta.

2. **Browse what is offered.** The complete list is at claude.ai/directory/connectors.

3. **Install a connector.** While you work, Claude suggests connectors that are relevant. On desktop you install one with a click, and on mobile with a few taps.

4. **Use it in any conversation.** Once a service is connected, it is available in every conversation you have with Claude.

5. **Know what connecting means for your data.** Connecting a service grants Claude access to it on your behalf. Anthropic states that your data from that app isn't used to train its models and that the app doesn't see your other conversations with Claude.

6. **Disconnect when you want to.** You can disconnect a service at any time.

7. **Read more if needed.** Anthropic's Help Center explains how to get started with connectors and sets out security and privacy best practices for connecting data sources to Claude.

Developers have a separate path. Anyone who builds a product that would be useful in Claude is invited by Anthropic to submit it to the connectors directory.